**Worked example: a Ruby script that prints a toast as Claude writes it**

A developer wants a terminal script that asks the Claude API for a short wedding toast, shows the words as they are generated, and then reports how many output tokens the reply used. The script uses the Anthropic Ruby SDK, and `client` is an SDK client that already exists.

The first step opens the stream. `client.messages.stream` takes the usual message parameters: a model, a `max_tokens` limit and a list of messages. The model name is written as a Ruby symbol.

```ruby
stream = client.messages.stream(
  model: :"claude-opus-5-6",
  max_tokens: 64000,
  messages: [{ role: "user", content: "Write a four-line wedding toast" }]
)
```

Next comes the live display. `stream.text` yields the pieces of text as they arrive, so printing each one makes the toast appear gradually.

```ruby
stream.text.each { |text| print(text) }
```

The last step reads the totals. `stream.accumulated_message` waits for the end of the stream and returns the accumulated message, which carries the final usage.

```ruby
message = stream.accumulated_message
puts
puts "Output tokens: #{message.usage.output_tokens}"
```

These last two steps cannot trade places. If the script fetched `stream.accumulated_message` first, that call would consume the stream, and the later `stream.text.each` loop would receive nothing. The terminal would show a token count and no toast. Text is read first and the accumulated message second.